Even a parent organization's key can receive 404 when it asks the Compliance API for the current Security posture results of an organization beneath it. One reason is the state of that organization's page in claude.ai. If the Security posture page, headed Security Center, has been turned off there, the results endpoint answers 404 for that organization whichever key calls it, and it keeps doing so until someone turns the page on.